Noor is rewriting her team's code-review plugin on a side branch. She keeps the branch in a worktree, a second working copy of the repository alongside the main checkout, and starts her Claude Code session there from the desktop app. Her edits under the worktree's `.claude/skills/` seem to have no effect: the plugin behaves like the old version.

In a Claude Code session started from the desktop app in a worktree, a repository plugin may load from the main checkout's `.claude/skills/` rather than from the worktree's. What Noor is testing could be the unedited copy in the main checkout.

Before debugging her changes, she should compare the two folders and see which one matches the behavior she observes. If she added a brand-new plugin only in the worktree and it didn't load, the same rule is a possible cause.